**Automatic restart for tasks on Linux SSH hosts**

The automatic restart for tasks on Linux SSH hosts was added for third-party deployments in Claude Desktop v6.6395.0 (2026-11-17). If the app closes in a crash, an update or similar, and Claude Code ends mid-task, the app restarts Claude Code when it next reaches the host. The work continues in the saved permission mode, with nobody at the computer. A normal quit prevents the restart.